A question about a WorkOS dashboard field such as the Sign-in endpoint or `initiate_login_uri`, or a request for a WorkOS docs URL or term, is what one skill in the Claude marketplace's WorkOS plugin is intended to handle. That same skill directs new AuthKit setups to begin with a command requiring no WorkOS account:

```
npx workos@latest install
```

The skill carries the name `workos`.